# Decision guide: incubate, propose as an extension, or promote to core MCP

A group with a new capability for the Model Context Protocol (MCP) has several routes under SEP-2133, the extensions proposal created on 2025-01-21. That SEP (an MCP proposal document) is Final and preserved as a historical record; later protocol changes appear in the current specification. An extension here means an optional addition that goes beyond the core protocol.

**The idea still needs discovery or prototyping.** Start an experimental extension. This pathway exists so that Working Groups and Interest Groups can explore and build together ahead of formal SEP submission. It also suits work that spans companies, because it offers neutral governance, clear anti-trust protection and IP clarity.

**The design is already worked out.** Skipping incubation is allowed. Beginning as an experimental extension is encouraged, yet optional.

**An experiment is ready for official status.** Submit it through the standard SEP process, on the Extensions Track, the SEP type for extensions. The proposal MAY point to the experimental repository and to reference implementations from the incubation period to demonstrate that the extension is practical.

**An extension looks like it belongs in the protocol itself.** Some extensions MAY eventually become core features. That move SHOULD be handled as a Standards Track SEP, and it gets its own core maintainer review, separate from the one that accepted the extension.

**The capability serves one industry.** Expect it to stay an extension. Not every extension is suitable for the core protocol, industry-specific ones being an example, and an extension may remain one indefinitely.